**AWS CodeCommit: switching from SSH to HTTPS in Claude Desktop**

AWS CodeCommit is one of two services, along with Azure DevOps, where Git over SSH will stop working in Claude Desktop chats and tasks. In Claude for Government and Claude Desktop on third-party (3P), administrators should have CodeCommit users set up HTTPS credentials for the service. Those users then point the remote of each clone at the repository's `https://` URL. January 4, 2027 is the date to be ready for this older-servers security change.